**Q: I'm moving an older TypeScript integration forward, and `display_title` and `latest_version` have vanished from my beta Skill objects. I also used to look up versions by their timestamp. What do I use now?**

Version 0.122.0 (2026-08-27) of the Anthropic TypeScript SDK changed all three for `client.beta.skills`. On `BetaSkill`, the Skill object, `display_title` became `display_name` and `latest_version` became `latest_version_id`. The switch to `display_name` also applied to `SkillCreateParams`, so code that creates Skills needs the edit too.

Skill versions got new types, `BetaSkillVersion` and `BetaDeletedSkillVersion`, which replaced the `Version*Response` types. The Unix-timestamp `version` field was removed. A `BetaSkillVersion` is addressed by its `id`, which has the form `skver_…`.